If a Claude Code watch on your pull request passes over a colleague's comments in a private repository on bitbucket.org or Azure DevOps, that person may not be allowed yet. Provided you trust them, make them a reviewer. Once they have left a comment, enter `/steward` at the Claude Code prompt and reply yes when it shows `Let Claude act on this reviewer's comments`. The setting where you can revise that decision is `codeHostReviewers`, found in `~/.claude.json`.